Adjusting a browser call's input on the way in, or its result on the way back to Claude, takes code wrapped around the call. For drivers of the beta browser toolset in Anthropic's Python and TypeScript SDKs, you get both positions by overriding `execute` and invoking the parent version in the middle. Inside a TypeScript override, with `redact` as your own function:

```typescript
// input may be modified here
const result = await super.execute(ctx, name, input);
return name === "get_page_text" ? redact(result as string) : result;
```